**Q: Can I put Linked billing authorization codes on a job queue and redeem them in an hourly batch?**

An hourly batch is too slow. The authorization code that Claude Platform's Linked billing (beta) delivers to your redirect URI expires after 5 minutes, so your back end should exchange it at once, right after checking the callback. Three things go along with the code. The first is the PKCE code verifier, the random secret you created and stored to prove your back end started this approval. The second is the redirect URI you sent in the pushed authorization request. The third is a client assertion for your app. If you try to exchange an expired code, the response is `invalid_grant`.